An engineer at a small charity has a tight budget and a bilingual audience, and he wonders whether every question has to go to the same model. Ask Aya, the National Domestic Workers Alliance's (NDWA) support tool for domestic workers, shows another arrangement. It routes queries, evaluations, and monitoring across Claude Opus, Sonnet, and Haiku depending on the complexity of the question. This keeps the architecture model-agnostic while managing cost. Anthropic's case study also lists what NDWA tested. Beyond privacy, the team evaluated each candidate model provider continuously on three things: accuracy, a tone that sounds like NDWA's own organizers, and cultural fluency across English and Spanish. The engineer can note that these evaluations were continuous, not a single check at selection time.